# What Claude writes between tool calls

An agent built on the Messages API can produce two different kinds of content in the gaps between its tool calls. *Interleaved thinking* is reasoning that happens there. A *progress update* is a short note, addressed to the person watching, on what Claude found and what it does next. The two share a position in the conversation and differ in purpose. On a model that supports progress updates, such as Claude Fable 5.2 or Claude Opus 5.6, one response may hold interleaved thinking, progress updates, or the two together.

A progress update travels in a thinking block of its own, and that block is empty by default. Setting `thinking.display` to `"updates"`, with the `thinking-display-updates-2026-08-18` beta, fills in the updates while the reasoning blocks stay empty.

What the application reads in a filled block is a summary of the note. The complete note reaches Claude again when the application returns that block with its next request, so the block holds more for the model than it displays to the user.

Most updates introduce the tool call that follows them. An interrupted response is a case to plan for: when a response from a supported model such as Claude Opus 5.6 is cut off, its last block can be a progress update reporting the interruption.

All of this depends on a request field. Managed Agents doesn't offer the display setting, since an agent has no `thinking` field in which to put it. Applications on Managed Agents follow an agent's progress through session events.